**Q: How would you write a "will this fit, and if not, what size?" helper for Claude API images?**

A size fits when each side, rounded up to a multiple of 28, is at most `max_edge` and the visual-token count is at most `max_tokens`. Otherwise, binary-search the largest width that fits, deriving the height from the aspect ratio. Portrait images are handled by swapping the sides. In Python:

```python
import math

def resized_size(width, height, max_edge, max_tokens):
    def fits(w, h):
        return (math.ceil(w / 28) * 28 <= max_edge and math.ceil(h / 28) * 28 <= max_edge
                and math.ceil(w / 28) * math.ceil(h / 28) <= max_tokens)
    if fits(width, height):
        return width, height
    if height > width:
        h, w = resized_size(height, width, max_edge, max_tokens)
        return w, h
    aspect = width / height
    lo, hi = 1, width  # lo always fits; hi never fits
    while lo + 1 < hi:
        mid = (lo + hi) // 2
        if fits(mid, max(round(mid / aspect), 1)):
            lo = mid
        else:
            hi = mid
    return lo, max(round(lo / aspect), 1)
```

Pass 2576 and 4784 for Claude 4.7 and later models, or 1568 and 1568 for all others. The result is the size before padding.